**When Claude Code stops asking about dangerous removals**

You may come back to a terminal session and find that Claude Code is refusing critical-path removals, such as `rm -rf` on your working directory, instantly and with no prompt. Sending a new message resets the count behind this behavior. The cause is that three timed prompts in that session went unanswered until their two-minute countdown ended. This rule belongs to the countdown prompt for critical-path removals in `auto` and `bypassPermissions` modes, a time limit that applies from Claude Code v2.1.281.